The Smart Embed postMessage Bridge Pattern is an example file in the phone skill of the partner-built Zoom plugin, which lives in the anthropics/knowledge-work-plugins GitHub repository. It describes how a host web page talks to Zoom Phone Smart Embed, a phone interface loaded in an iframe. According to the example, Smart Embed's event and control flow is based on `window.postMessage`, and reliability depends on two things: strict initialization order and origin validation.